**Why Claude sometimes reads the VS Code terminal without asking**

If Claude looked at your terminal or open tabs with no prompt, check the permission mode of the Claude Code VS Code extension. This lookup, available from version 2.1.339, might happen without a question in Auto, Plan, or Bypass permissions mode, although a `Read` deny rule makes Claude ask before it reads the terminal in those modes. Under Manual or Accept edits, asking is the default, and you preview the text Claude would get in a prompt titled **Allow reading this terminal text?** All of this holds only while you have added no permission rule for the lookup tools.